For staging social posts in HubSpot, the social-content-engine skill in Anthropic's Small Business plugin sends its API calls to this base URL:

```
https://api.hubapi.com
```

Authentication is by Bearer token, and the token can come from OAuth 2.0 or be a private app token. The skill notes that this staging path requires HubSpot Marketing Hub Professional or higher.